**Briefing: Remote Assist in the Zoom Plugin's cobrowse-sdk Skill**

The partner-built Zoom plugin for Claude lives in the `anthropics/knowledge-work-plugins` GitHub repository, under `partner-built/zoom-plugin`. Its README describes it as "A Claude plugin for planning, building, and debugging Zoom integrations." By the README's account, the plugin helps a developer choose the right Zoom surface, shape an implementation, debug failures, and reach the right Zoom references without reading the whole documentation tree first.

One of the skills in the plugin's `skills/` directory is `cobrowse-sdk`. That skill includes an example page titled Remote Assist, stored at `partner-built/zoom-plugin/skills/cobrowse-sdk/examples/remote-assist.md`.

The Remote Assist page defines the feature in one sentence: "Remote assist allows approved agent interactions (for example, scrolling) during active sessions." Three details in that sentence set its scope:

- **Approval.** The interactions that remote assist allows are approved ones.
- **Timing.** They take place while a session is active.
- **Example.** Scrolling is the single interaction named, and it is given as an example rather than as a full list.

The example page is short and contains no code. After the definition it points the reader to two references, labeled "Features (official)" and "API (official)". This fits the routing role that the README gives the plugin: the page states what remote assist permits and then directs the developer to the official features and API material.